A cardiology nurse who reviews charts for quality reporting has been asked to list what an AI tool would need to do to help with her job. She recalls a case on which she and two colleagues disagreed. Anthropic's April 8, 2026 article on Carta Healthcare notes that three abstractors, the specialists who turn patient records into registry data, can review the same cardiac case and reach different but defensible answers when physician notes point one way and imaging studies another. In that article, Hannah Glaser, Applied AI Applications Manager at Carta Healthcare, names four abilities that an AI system needs: reading clinical language in context, weighing conflicting evidence across documents, applying temporal logic relative to specific procedure dates, and handling ambiguity. Her example of temporal logic is that a weight assessed after the procedure doesn't count as a pre-procedure weight.